Learners on a language-practice app hold live conversations with a tutor that must answer quickly and still explain tricky grammar well. The prototype runs on Claude Opus 5.6, and the developer wants snappier turns and a smaller bill without dropping to the cheapest option.

Claude Sonnet 5.6 is the model Anthropic describes as the best combination of speed and intelligence. Its comparative latency is Fast, whereas Claude Opus 5.6 is Moderate. Base pricing is $2 per million input tokens and $10 per million output tokens, which is half of the $4 and $20 charged for Claude Opus 5.6.

To try it on the Claude API, the developer changes the model ID from `claude-opus-5-6` to `claude-sonnet-5-6`. The latency rating is relative to the current lineup; real timing varies with prompt length, output length and thinking effort.